Something has broken in a fund's systems, and an on-call engineer is already discussing it with colleagues in a Slack thread. He wants AI help in that same conversation, where everyone can see it and join in.

Claude Tag, used as @Claude in Slack, brings Claude into Slack threads, where several people can work with it at once. Anthropic's guide "The AI investment firm" describes this case: engineers can tag in Claude and the principal engineers involved to triage a break. Claude reads the thread, answers with the firm's data, takes on longer tasks, and posts updates in the thread. The engineer tags Claude and the principals, and the group follows the updates there. The guide's second example is an investment team working through an idea together with Claude Tag.